Never take a client ID or application name from an email or chat message when authorizing Anthropic on an Azure Key Vault key. For Claude's customer-managed encryption keys (CMEK), exactly one identity is valid, and you add its service principal to your Entra tenant from the Azure CLI or Cloud Shell:

```bash
az ad sp create --id 8635ae1a-3e5d-44e8-a4ed-e0f614466f87
```

The UUID in that command is the client ID of Anthropic's multitenant application, whose name is `anthropic-cmek-client-us`.